**I run evals for a living. How does Notability decide a new Claude model is ready for Notability Learn?**

Through qualitative review and user feedback. Matt Todd, Senior Engineer at Notability, explained the approach for Notability Learn, the note-taking app's AI study layer: "We do a lot of qualitative evaluation of model output since there are so many different failure mechanisms." He added, "Our most important metric when evaluating a new model is user reports via our thumbs up/down buttons." New Claude models roll out slowly while the team watches perceived performance and builds confidence. Notability also runs an internal evaluator on every release.